"Signature is invalid" (Error 3712) makes a join fail in the Zoom Meeting SDK for Web. The Zoom plugin's troubleshooting guide, in Anthropic's knowledge-work-plugins repository, lists four causes. The SDK Secret may be wrong, which can be verified in Zoom Marketplace > App > App Credentials. The signature may have expired; the default expiration is 2 hours, and the signature should be regenerated if needed. In v5.0.0 and later, the appKey prefix may be missing from the signature. Finally, the signature may have been produced with the wrong algorithm.